`claude_plugin_updated`, `claude_plugin_served_version_updated` and `claude_plugin_deleted` are plugin events on the Compliance API Activity Feed of a Claude Enterprise organization. `claude_plugin_updated` is recorded when a new version is uploaded to an existing plugin. `claude_plugin_served_version_updated` is recorded when the served version, the one members get, changes. `claude_plugin_deleted` is recorded when a plugin is deleted on its own, through the Plugins API or in claude.ai.